**Question:** Compromise steps for Claude Enterprise MCP tunnels branch on a banner or a "Beta token," and our tunnel's page has neither. It has a token I can rotate but can't view. Which branch?

**Answer:** You are probably looking at a **Tunnel token**, which the page shows in place of a banner or **Beta token** when your organization doesn't have access to MCP tunnels. What you can do with it decides the branch:

| Tunnel token | Steps to follow |
|---|---|
| Its value can be shown | Steps for "This is a beta tunnel." |
| It can only be rotated | Steps for a **Beta token** |

Since yours is rotate-only, follow the **Beta token** steps.